Cell comments are the preferred place for Claude's explanations of complex spreadsheet formulas. They travel with the spreadsheet, whereas external documents get separated from the file and lost. A user working with Claude on an inherited model can ask it to add comments explaining complex formulas directly in the file, so that each explanation sits where it is needed.